# From One Request to a Full Integration: The Layers of Claude API Knowledge

A first call to the Claude API sends one user message and prints one answer. The knowledge needed beyond that point falls into a layer that all projects share and a layer that depends on the project.

## The shared layer

Certain Messages API patterns appear in every Claude integration, whatever the product does. Three of the core ones are named here, though the set is larger:

- **Multi-turn conversations** are exchanges that continue past a single question and answer.
- **System prompts** are a core pattern of the same standing.
- **Stop reasons** tell a program why a response ended.

Because no integration does without these patterns, they are the natural subject of study as soon as the first request succeeds. Stop reasons belong in this first round of learning, next to system prompts and multi-turn conversations, and not among the extras.

## The project-specific layer

Once the basics are comfortable, two surveys on Claude Platform help to shape a particular application. The Features overview catalogs all Claude capabilities, with tools, context management and structured outputs among its entries. The Models overview supports a different decision, the choice of a Claude model, and offers two dimensions for it: what each model is capable of and what it costs.

## An illustration

Consider a developer who is building a recipe assistant. She first learns to carry a conversation across several turns and to read stop reasons. Afterward she browses the Features overview to see whether structured outputs or tools suit her design, and she weighs capability against cost in the Models overview to settle on a model.